**Briefing for Site Investigators: Record Keeping Under the NIH/FDA Protocol Template**

*Subject:* Section 10.1.9, "Data Handling and Record Keeping", of the NIH/FDA Phase 2 and 3 clinical trial protocol template used by the clinical-trial-protocol skill in Anthropic's anthropics/healthcare repository.

*Records the site keeps.* Every participating site will maintain appropriate medical and research records for the trial. The template requires this to be done in compliance with International Conference on Harmonisation Good Clinical Practice (ICH GCP) and with the regulatory and institutional requirements that protect participant confidentiality.

*Outside access.* A site in an NIH-sponsored or NIH-affiliated study will let authorized representatives of the NIH, the sponsor and regulatory agencies examine clinical records. Copying is allowed when applicable law permits it. The stated purposes are quality assurance reviews, audits, and evaluation of the study's safety, progress and data validity. The protocol itself should describe who will have access to records.

*The investigator's role.* The template's example wording, offered as a guide to customize, places data collection with the site's clinical trial staff, working under the supervision of the site investigator. It makes the investigator responsible for four qualities of reported data: accuracy, completeness, legibility and timeliness.

*A practice the template rejects.* A participant's inclusion in the study may not be recorded only on the case report form (CRF). The medical record should show study participation as well. The template's reason is that anyone accessing the patient's medical record should have adequate knowledge that the patient is in a clinical trial.